A principal permitted to fetch session metadata at `GET /v1/sessions/{id}` on Claude Platform on AWS can also read what was said in that session. The same IAM permission spans the conversation history (`/events` and `/events/stream`), the session's resources (`/resources` and `/resources/{id}`), and its threads with their own events (`/threads`, `/threads/{id}`, `/threads/{id}/events` and `/threads/{id}/stream`). Each of these `GET` routes under a session maps to `GetSession`.